Build-connector, a skill in Anthropic's Small Business plugin that guides Claude in connecting an owner's software tools, sets a single rule for where credentials are kept. A credential is whatever grants access to a system, such as an API token. Whatever its type, the skill says it belongs in the platform's own credential storage. Three places are ruled out entirely: a file, a prompt and a URL.